**Q: I run Claude Code in auto mode, and sometimes a command gets refused with no prompt. Can I run a script when that happens?**

Yes, register a hook for the `PermissionDenied` event. A hook is a handler that Claude Code runs automatically at a set point in its lifecycle, and this one runs when the auto mode classifier denies a tool call. It also covers denials that come with no verdict: either the classifier's response didn't parse, or a safety check separate from auto mode refused the classifier's own request. Typical uses are logging denials, adjusting your configuration, or telling the model it may retry the call.

```json
{
  "hooks": {
    "PermissionDenied": [
      {
        "matcher": "Bash",
        "hooks": [
          {
            "type": "command",
            "command": "/path/to/log-denial.sh"
          }
        ]
      }
    ]
  }
}
```